Daniel's company has a production service receiving Zoom meeting events. To test a change, he starts a second copy on his laptop with the same settings, and the production service's connection closes at once.

This matches a limit described in the `setup-zoom-websockets` skill of the Zoom plugin for Claude (anthropics/knowledge-work-plugins repository). A Zoom WebSocket is a persistent connection tied to an event subscription, which is set up in a Server-to-Server OAuth app under **Feature** → **Event Subscriptions** and identified by `subscriptionId` in the connection URL. The skill warns: "Only ONE WebSocket connection can be open per subscription at a time. Opening a new connection will close the existing one."

The newer connection wins, so Daniel's laptop displaced production. Before connecting with a subscription, he should check whether another process is already using it, because the two cannot stay connected together.